**Claude Managed Agents and its own toolset**

Claude Managed Agents supplies Claude with a set of built-in tools on Claude Platform. Once a session is running, Claude puts those tools to work autonomously. The toolset can be extended with custom tools, which are functions that a developer defines. Managed Agents has a method of its own for adding them, so a developer working in Managed Agents follows that method when the built-in tools don't cover a task.